**I'd like to hand Claude whole jobs with several steps, like researching a topic and then producing a document. Which Claude Academy course covers that?**

Look at "Introduction to Claude Cowork", which teaches you to delegate multi-step work to Claude in Cowork. You learn to set up workspaces, give Claude context and run task loops. The course also covers using plugins for research, documents and browser tasks, so both parts of your example are included. Plan on 2.5 hours for its 14 lessons and 1 quiz.